# Design note: where Claude for Outlook hands control back to the user

Claude for Outlook, Anthropic's add-in for the Outlook inbox and calendar (Pro, Max, Team, and Enterprise plans), never sends mail or invites and does not request the `Mail.Send` permission. Several features end at a point where the user acts.

**Email.** A request such as "Forward this to Dana with a two-line summary" ends with an unsent draft in Outlook's own compose pane, and the same is true of replies and reply-alls. Claude picks reply or reply-all deliberately. Before it adds someone who was not on the thread, it warns the user.

**Invites.** To find a time, Claude consults free/busy for everyone whose calendar is visible to the user and offers slots that stay within working hours and respect existing holds. Attendees, subject, and agenda go into the native appointment form, where the user reviews and sends the invite.

**Repeating meetings.** These involve two user actions. The organizer opens a new invite, a saved meeting, or a whole series for editing and asks something like "Make this weekly through the end of June". Claude states the pattern, dates, time, and time zone it will set and waits for permission. Even after that, the change is neither saved nor sent until the organizer clicks Save or Send. All-day events are outside this feature.

**The style guide.** This is the record of how the user writes. The user can edit it in Settings or select "Learn my writing style" again. When the user instead describes the desired tone in chat, Claude displays the edit in a card and saves it only with permission. Claude offers such edits while "Let Claude suggest improvements", found under Instructions in Settings, is on.